**The API names a feature your handler has never seen**

An application may map a few known feature names to fixes and then receive a name missing from its list. With message threads, a beta of the Claude Messages API enabled by `message-threads-2026-08-12`, the intended reaction is to send the request without the `thread` field. The unfamiliar name arrives in `error.details.unsupported`, and the error carrying it is the 400 `thread_unsupported_request`. That error used no tokens and left the thread unchanged.